**From Pilot to Production with Claude Code: A Staged Timeline**

Anthropic's article "How to scale agentic coding across your engineering organization" gives an order of stages for adopting agentic coding tools, which are tools that understand broad context and carry out multi-step coding tasks. Claude Code is Anthropic's tool in this category.

**Stage 1: Pilot.** Adoption begins with a focused pilot group. Anthropic suggests 20-50 developers who already use AI-assisted tools.

**Stage 2: Expertise.** The organization develops internal expertise that will help broader adoption.

**Stage 3: Infrastructure.** Next comes the infrastructure that supports success.

**Stage 4: Expansion.** Only then does the organization expand, and it does so deliberately, using internal champions and events like hackathons.

The scope of the tasks can widen gradually as well. Claude Code fits into existing development workflows through terminal integration, and Anthropic says that a team can start with specific tasks like testing or documentation before moving on to complete feature development. Longer runs are possible: according to Anthropic, tools like Claude Code can work for extended periods, keeping context and building on what they did earlier. Its example is Rakuten's seven-hour autonomous refactoring session, cited as sustained technical work without human intervention. Anthropic adds that the duration depends on the complexity of the task and the requirements of the project.

Anthropic says that the path from pilot to production requires patience and systematic planning. Organizations that invest in this foundation, it reports, tend to develop faster, have more satisfied engineers, and gain capacity for previously difficult projects.